To have a Claude Managed Agents agent update rejected when the version you hold does not match, include `version` in the request. A mismatch then produces a 409 error, a behavior called optimistic concurrency. To have the update go through with no such check, omit the field, which became allowed on July 22, 2026. That date also brought a creation-time setting: an agent's effort level could be chosen by placing `effort` inside the `model` object.